# How to review, cap, or remove a linked app in the Claude Console

This guide is for customers whose Claude organization has approved an app through Linked billing, a beta feature of Claude Platform OAuth that lets the app bill usage to the organization. All steps take place on the **Linked platforms** page and require the Admin or Billing role.

You don't have to be the person who approved the app. The organization as a whole holds the connection, and it survives the approver's departure.

**See the cost.** The page shows what the app has cost this month.

**Set or change the app's cap.** Click the app, then **Set spend cap** or **Edit spend cap**. Enter whole dollars. Entering $0 USD, the lowest value, makes every request fail. Once the app is live there is no practical upper bound.

**Set a default.** Under **Default spend cap**, click **Set default** or **Edit**. Every linked app without a cap of its own receives that whole amount. With a $50 default and two such apps, each has $50.

**Remove the app's cap.** Click the app, **Edit spend cap**, and **Remove cap**. The app falls back to the default cap, or runs with none.

**Lift a refusal early.** An app stopped by its cap stays refused until the next month begins, at 00:00 UTC on day one, unless you raise or remove the cap. Allow roughly a minute for the change to apply.

**Unlink.** Click the app, choose **Unlink**, and confirm in the dialog box.